Adding collaborators to a Zoom task and removing a collaborator from it are two APIs that share a pair of classic OAuth scopes, `tasks_collaborator:write` and `tasks_collaborator:write:admin`. Retrieving a task's collaborators is a separate API with its own pair. In the scope list of the partner-built Zoom plugin for Claude, kept in Anthropic's knowledge-work-plugins repository, that read pair is `tasks_collaborator:read` and `tasks_collaborator:read:admin`.